A user who adds the official Claude plugin for Dart and Flutter gets a server component that runs locally, on that user's own computer. The Claude plugin marketplace shows this in the plugin's "What's included" list, next to the plugin's skills. The plugin is named Dart and Flutter, and the locally running component is the Dart MCP Server.